Console Admin API keys and Enterprise Admin API keys are deleted in different places. Both are Admin API keys, which programs use to manage and report on a Claude organization. An old Console Admin API key is deleted in the Claude Console (`platform.claude.com`), on the Admin keys page. An old Enterprise Admin API key is deleted in claude.ai, on the API settings page. Keys under Centralized Management, which work across a parent organization's organizations, are created and deleted on the API keys page of admin.claude.com.